**Worked example: auditing a leaked Console Admin API key**

A Console Admin API key was committed to a shared repository. The key could call both the Compliance API Activity Feed (the log of organization activity events) and the Admin API, so the investigation needs two passes. The key is deleted immediately, before any auditing, and a different key runs the queries.

**Pass 1: Compliance API calls.** Narrow the feed on the server by activity type:

```
GET /v1/compliance/activities?activity_types[]=compliance_api_accessed
```

Then filter in the client. Keep each activity where `actor.type` is `api_actor` and `actor.api_key_id` matches the leaked key.

**Pass 2: Admin API calls.** These are logged under other activity types, so the first query misses them. Drop the filter:

```
GET /v1/compliance/activities
```

This time keep the activities where `actor.type` is `admin_api_key_actor` and `actor.admin_api_key_id` matches the key. Do not paste in the ID from pass 1. The `admin_api_key_id` carries a different prefix from the same key's `api_key_id`.

**Interpreting the result.** Suppose pass 1 returns nothing for the key. The report can say that no `compliance_api_accessed` activity was found, but it cannot say that the key went unused. Certain Compliance API calls leave no trace in the Activity Feed, and that includes calls that succeeded.

**Closing the incident.** Rotate every downstream credential that the leaked key could reach. For a leaked Compliance Access Key, the response is the same deletion, the pass 1 audit and the downstream rotation.